**My plugin repo has both `bun.lock` and `package-lock.json`. Which package manager does Claude Code pick for the dependencies?**

Bun. When Claude Code installs a cached plugin's Node.js dependencies, the lockfile in the plugin root determines the package manager: `bun.lock` means Bun, while `npm-shrinkwrap.json` or `package-lock.json` means npm.

With more than one present, Claude Code takes the first match in this order:

1. `bun.lock`
2. `npm-shrinkwrap.json`
3. `package-lock.json`

So `bun.lock` wins over either npm lockfile, and `npm-shrinkwrap.json` wins over `package-lock.json`. If you want npm to perform the install, leave `bun.lock` out of the plugin's root directory.